Attio's integration for Claude has four tools for notes and three for tasks. The note tools are `create-note`, `get-note-body`, `search-notes-by-metadata` and `semantic-search-notes`. The task tools are `create-task`, `update-task` and `list-tasks`. Attio is a CRM (customer relationship management system), and these seven tools are named in its listing in the Claude marketplace.